The Mintlify plugin is an entry in the Claude plugin marketplace on claude.com for building documentation sites with Mintlify. Its listing names three jobs. The plugin converts non-markdown files into properly formatted MDX pages, MDX being the page format used in Mintlify projects. It adds and modifies content while using Mintlify's components correctly. It also automates documentation updates.